**The Zoom plugin's REST API skill and meeting CRUD**

The REST API skill in the partner-built Zoom plugin for Claude is where the plugin's zoom-mcp skill sends tasks that require deterministic meeting CRUD, meaning create, read, update and delete operations on meetings. The zoom-mcp skill cautions against assuming that such operations exist on the current Zoom MCP surface, Zoom's hosted Model Context Protocol server, which is centered on meeting search, asset and recording retrieval, and Zoom Docs creation.